**The output format of a message thread helper**

The output format is the structured output setting that tells Claude what shape its reply should take. On message threads, a beta Messages API feature enabled by the `message-threads-2026-08-12` header, the Claude SDK helper receives this format at creation time. It then holds for the thread's later turns, none of which can replace it. In Ruby, for instance, the format is the `output_config: {format: MyModel}` argument to `thread(...)`, and in Java it is `outputConfig(MyClass.class)`.